**The rollout advice in Anthropic's coding agent security guide**

"The enterprise guide to securing coding agents," published by Anthropic on November 23, 2026, says that its Claude Code controls work as layers, each covering what the others miss. Those controls include permission rules, hooks, sandboxing and managed settings. For getting started, the guide recommends a pilot on one repository, which shows how the layers hold up in the organization's own environment before the rollout is widened.